An agency built a marketing-copy assistant and is handing it to a client, who will resume saved chats under their own account. The developer wants to know whether Claude's earlier reasoning goes along.

That depends on the model. Under preserved thinking, the Claude API feature that determines which returned thinking blocks are usable, blocks from these models work only in the account that produced them or a linked one:

- Claude Fable 5.2
- Claude Mythos 5.2
- Claude Opus 5.6
- Claude Sonnet 5.6
- Claude Sonnet 5.5
- Claude Haiku 5.5

In any other account, the API drops those blocks and doesn't bill them, and the drop doesn't fail the request. What counts as the account depends on the platform, so the agency should check that for the client's setup. The client's code keeps sending the full history either way.